`tool_use` blocks in `response.content` are the calls that Claude Fable 5.1 wants run, and a batched response holds several. With the Anthropic Python SDK, the client walks through the content, reads each call's arguments from `block.input`, and builds one `tool_result` per call, linked by `block.id`. All results travel in one user message. In this example, `FILES` is a dictionary of file contents keyed by path, and the requested paths exist in it.

```python
tool_results = []
for block in response.content:
    if block.type == "tool_use":
        path = block.input.get("path")
        tool_results.append(
            {
                "type": "tool_result",
                "tool_use_id": block.id,
                "content": FILES[path],
            }
        )
messages.append({"role": "user", "content": tool_results})
```